**Project tags cover part of Claude Enterprise spend**

Project tags classify usage and cost by a label on a claude.ai project, such as `cost_code` set to `CC-4410`, and their coverage has two boundaries. A tag counts only for usage that takes place inside its project, and only in some Claude products. Usage that has no project is not reached by any project's tags. The Admin API that sets them is in beta for eligible Claude Enterprise organizations.